Jailbreaks, prompt injections, and harmful outputs from Claude share one reporting destination. Anthropic counts each of them as a model safety issue, and it asks people who encounter one to submit it on HackerOne, through the Model Safety Disclosure Program. Someone who has discovered a prompt injection affecting Claude, for example, uses the same program as someone who has found a jailbreak.